**Won't the model grader in the Claude Cookbook RAG guide fail my answers whenever they're phrased differently from the reference? My pipeline tends to add detail and use numbered lists.**

That isn't how grading went in the recorded run of the Retrieval Augmented Generation guide (July 2, 2024). The judge, Claude 3.5 Sonnet, graded on substance. Answers passed when their wording, formatting or level of detail differed from the reference, provided that no critical information was missing or contradicted. One answer that used a numbered list in place of prose was marked correct.

Critical factual errors did fail. An answer claiming that Claude 3.5 Sonnet and tool use both became generally available on June 20, 2024 was marked incorrect, because it merged two separate release dates into one.